An accounting software vendor tested two models for its Claude support chatbot. The team preferred the more advanced model's explanations of year-end closing, but chose the other one because customers waited too long in front of an empty chat bubble.

Streaming can change that decision. When a chatbot streams, it shows the response piece by piece as it arrives. The progressive display mitigates the impact of longer processing times, so in some cases streaming makes it possible to use a more advanced model with a higher base latency. This holds in some cases only, so the vendor should repeat its comparison with streaming switched on. To do that, the developer uses the Anthropic Streaming API, sets up the front end to accept incoming chunks of text, and displays each chunk on arrival. The full response is also saved for customers who leave the page and return.